`get_info_from_identifiers` is the first tool that the funding-digest skill, in the partner-built S&P Global plugin (anthropics/financial-services), tells Claude to check when a known company comes back with empty results. If that lookup fails, the next options are the alias listed in `references/sector-seeds.md` or the `company_id` used directly. The skill lists three common mismatches between brand and legal name: Together AI is "Together Computer, Inc.", Character.ai is "Character Technologies, Inc.", and Runway ML is "Runway AI, Inc."